For Zoom Video SDK web apps whose camera or microphone does not work, the Zoom plugin's Video SDK web reference (in anthropics/knowledge-work-plugins) offers three solutions. A developer or user can check the browser's permissions under Settings → Privacy → Camera/Microphone, close other apps that are using the device, and try a different browser. The Zoom Video SDK is Zoom's kit for building custom video experiences with a developer-controlled UI.